**We have three different prefills in our codebase. Is there one replacement for all of them?** *One gets JSON, one forces a Markdown table, and one stops the chatty lead-in. Target is Claude Opus 5.6.*

They share a first step and then diverge. Claude Opus 5.6 returns a 400 error for a prefill, which is an `assistant` message placed last in `messages`. In all three requests, end `messages` with a `user` message. Then choose by goal:

- **JSON that follows a schema:** use structured outputs, which make the response follow the schema.
- **The Markdown table, or any other format:** describe the format in the system prompt, the request's `system` field.
- **No preamble:** ask in the system prompt for a direct answer.

The two system prompt approaches don't guarantee how the response starts, so check the returned text.